**What about unapproved customers on Google Cloud?**

*Question:* We serve customers with Claude Models on Google Cloud (Google managed). Some are applying to Anthropic for zero data retention and haven't been approved. Is it fine to have ZDR on the project that handles them?

*Answer:* No. On Claude Models on Google Cloud (Google managed), keep zero data retention (ZDR) off the project that serves end customers who aren't approved. On this platform ZDR can cover a whole project, and Anthropic's approval is what sets which end customers can use ZDR on the models your terms cover. For the customers that Anthropic has approved, ask your account team how to send their traffic. Contact that team before you accept the Platform Zero Data Retention terms.